Connecting to a Cloud SQL for MySQL database, and then interacting with the database and its data, is the stated purpose of one plugin in the Claude marketplace. That plugin is named Cloud SQL MySQL, a slightly shorter form of the database's name without the word "for". Its marketplace page is claude.com/marketplace/plugins/cloud-sql-mysql.